Building optimistic and pessimistic versions of a forecast for the first time, a buy-side associate asks which inputs he should vary between them.

The scenario assumptions table in the initiating-coverage skill gives a starting list. The skill is in the equity-research plugin of Anthropic's anthropics/financial-services repository, and the table appears in Step 8 of Task 2:

```
Assumption                      Bull        Base        Bear
Revenue CAGR (2025-2029)        XX%         XX%         XX%
Gross Margin 2029E              XX%         XX%         XX%
EBITDA Margin 2029E             XX%         XX%         XX%
CapEx as % of Revenue           X%          X%          X%
[Add other key assumptions]
```

Four assumptions are compared across Bull, Base and Bear: revenue CAGR (compound annual growth rate) for 2025-2029, gross margin in 2029E, EBITDA margin in 2029E, and capital expenditures as a percentage of revenue. The last row leaves room to add other key assumptions.